**Failure handling** is shared between the two kinds of Inference hooks checks: prompt checks and file checks, the Claude Enterprise beta that sends details of claude.ai uploads to an AI security server. If that server doesn't answer a file check, this setting determines what happens. File checks also reuse the endpoint and signing secret that prompt checks use, and shadow mode, the rollout percentage and **Limit by role** apply to them too.